**Q: Before I let Claude loose on my Wander notes with the Wander.md plugin, can it roll back an edit? And is it right that publishing and deleting happen when I ask for them?**

Both points match the Wander.md marketplace listing. Its description of wander-notes, the plugin's component for note work, says that it shows history and undoes changes, and that it publishes or deletes a note when asked. The same component searches, reads, creates, edits and organizes Wander notes, and it keeps images and files in a vault. These capabilities are as the Claude marketplace listing for Wander.md describes them.